**Two login messages tied to an Entra ID SSO/SCIM email mismatch**

"Check which account you're signed in to" is a Claude login message that appears when the single sign-on (SSO) callback shows a different email than the person entered at login. It is one symptom of a Microsoft Entra ID SSO/SCIM email mismatch, where SCIM provisioning and SSO take the email from different attributes. Another symptom shows up in the Claude Code CLI, which reports an email mismatch error during its authentication flow. These symptoms are relevant to Enterprise plans and Console organizations using SCIM provisioning.